"Remote Control requires a claude.ai subscription" is a Claude Code error with two causes: you aren't signed in with a claude.ai account, or another credential is taking precedence over your login. When you're signed out, `claude remote-control` words it as `You must be logged in to use Remote Control. Remote Control is only available with claude.ai subscriptions.` Fix it by signing in from your shell:

```bash
claude auth login
```

If the message names another credential, remove that credential too and restart Claude Code.